To save a Zoom meeting's audio and video onto the machine's own disk in MP4 format, a Windows application built on the Zoom Meeting SDK uses local recording. The partner-built Zoom plugin in anthropics/knowledge-work-plugins covers this in its meeting-sdk skill, in the file `windows/examples/local-recording.md`, and names the SDK interface that supplies the capability: `IMeetingRecordingController`.